**First time using Message Batches on the Claude API with multi-turn chats, and I haven't configured anything about thinking. What does the API do with old thinking that no longer matches the conversation?**

A thinking block that no longer matches has failed the prefix check: something before it changed after Claude produced it, or a thinking block between others was left out or moved. The setting for this case is `prefix_mismatch_behavior`, which a batch item carries in `params.thinking.block_binding`.

When an item leaves it unset, the API drops the invalid blocks instead of returning the 400 error "The block is bound to a different conversation." There is one exception: on some models, the API can let the invalid blocks through rather than dropping them. If you'd prefer a failure to either outcome, set `"error"`, and the item resolves as `errored`.